`container` is a top-level object in the response to a Claude API request that uses the code execution tool. Its `id` identifies the sandboxed container in which Claude's commands ran, and that ID can be reused across requests. Reuse happens only when the developer passes the ID from an earlier response back. Any request that omits it runs in a new container.